**Decision guide: picking a skill in Pinterest Ads Optimizer - Automations.app**

Pinterest Ads Optimizer - Automations.app, a Claude marketplace plugin of read-only Pinterest Ads skills, divides its work among separately named skills. The questions below lead to four of them, following the descriptions in the plugin's listing.

**Do you need to set up a split test, or make sense of one?**
Choose `pinterest-ads-ab-test`. A split test, also called an A/B test, compares variants against each other. This skill either designs a Pinterest Ads split test or interprets one, and the test can concern creative, targeting or optimization.

**Do you need to square Pinterest's conversion or revenue figures with another record?**
That job belongs to `pinterest-ads-attribution`. It reconciles Pinterest Ads conversion and revenue reporting with GA4 (Google Analytics 4) or with aggregate order data. Either one can serve as the comparison.

**Is the question about how a budget is being spent over time?**
Pick `pinterest-ads-budget-pacing`. It reviews Pinterest Ads budget pacing and proposes capped budget scenarios. The listing attaches a condition to this skill: it does this "without changing spend."

**Is the trouble in the product feed or in merchandising?**
Go to `pinterest-ads-catalog-shopping`. Its review covers Pinterest Catalogs, product groups and Shopping ads, and it looks for practical feed or merchandising fixes.

The verbs in each description show what to expect back. The testing skill designs or interprets, the attribution skill reconciles, the pacing skill reviews and proposes, and the catalog skill reviews.